**Does Claude Code just write code, with testing and commits left to me?**

No, its range is wider than that. Anthropic's page for the webinar "Claude Code in an Hour: A Developer's Intro" says that Claude Code lets you delegate real coding work directly from your terminal. The work it names includes exploring codebases, writing and running tests, fixing bugs and committing code. Testing and commits are therefore among the tasks you can hand over. According to the same page, Claude Code does all of this "while keeping you in control at every step."